Yuki's analytics team wants events processed as they arrive instead of in periodic batches, and she has been asked to write up the proposal. Her first request to Claude was one vague line, and she wants wording that produces something reviewable.

In Claude Cowork, with Claude pointed at a folder holding her RFC (request for comments) template and notes, she can use this prompt:

```
Write a design doc for moving our event pipeline from batch to streaming. Look up prior art and architecture constraints, then draft the proposal in our RFC template: problem, goals and non-goals, two or three approaches with trade-offs, the recommendation, and open questions. I'll fill in the parts only I know.
```

The prompt works with or without the Engineering plugin's `/system-design` skill.